With limited eval budget left, the developer of an event-planning email drafter asks which mistake hurts more when searching Claude API model tiers and effort levels for savings: wrongly accepting a configuration or wrongly rejecting one.

The false pass is the expensive error. A lucky pass over the quality floor makes that cell the incumbent, sets the cost to beat, and prunes the true winner. Seeing the next tier down fail says nothing about whether the pass above it was real. The final confirmation run does catch the error, but only after the pruned cells are gone.

A false fail costs less, since it merely sends the walk one cell right, to higher effort. In practice, a pass inside the noise bar gets a second run before promotion, and a fail inside the noise bar is re-tested too.